The standard Claude API error shape is what the Claude Enterprise Spend Limits API uses for failed calls. Its response body includes a `request_id`, and that is the value to quote when contacting support. Separately, each request to this API has to send the `anthropic-version` header. The SDK and the `ant` CLI add that header automatically, while a cURL request sets it alongside `x-api-key`.